`.contextManagement(...)` is the builder call that sets up context editing in the Claude API Java SDK. It accepts a `BetaContextManagementConfig`, and the edit strategy is either a `BetaClearToolUses20250919Edit` or a `BetaClearThinking20251015Edit`. Context editing is in beta, so the call belongs on the `MessageCreateParams` from `com.anthropic.models.beta.messages`, and the request is sent with `client.beta().messages()`. Running `javap` on the edit classes reveals their exact setter names.

```java
.contextManagement(BetaContextManagementConfig.builder()...)
```